**Scoping an automated sync to the right folders**

An automated job that deploys Managed Agents definitions should not apply stray files from other parts of the repository, and walking `.` does exactly that. Name the resource folders the project has, such as `agents environments`, and start from wherever `claude-lock.json` (the file of resource IDs) lives, usually the root. Pull requests get a preview through `ant apply --dry-run agents environments`. Merged code on the default branch, and nothing else, gets `ant apply --yes agents environments`, followed by a commit of `claude-lock.json`. Both are Anthropic CLI commands.